Three Fable models, two Mythos models, three Opus models and two Sonnet models work with the Claude API's automatic retry of refused requests. The Sonnet IDs are `claude-sonnet-5-5` and `claude-sonnet-5-6`. For Opus they are `claude-opus-5`, `claude-opus-5-5` and `claude-opus-5-6`. Mythos has `claude-mythos-5-1` and `claude-mythos-5-2`, and Fable has `claude-fable-5`, `claude-fable-5-1` and `claude-fable-5-2`. Together these ten make up the supported model list for server-side fallback, which is in beta.